**When an app update expands what users can move**

An administrator of Claude Desktop on third-party (3P) who turned on export when it carried just sessions, their output files, and project names should expect it to carry more after an update. Once a user's app reaches 4.23118.0, the existing setting covers the other kinds of data, including memory and local MCP server commands. At 18.19841.0 it extends to designs and slide decks. Two keys under `claudeAiImport` control this: `enabled` lets users import that data, and `exportEnabled` alongside it lets them export it. Switching a key off stops the matching action.